Telling automatic from manual prompt caching in Claude API code is a matter of checking nesting. When the caching field appears alongside `model` and `messages`, the request uses automatic caching. When it appears inside a content block, next to `type` and `text`, the request uses manual caching. Either way the TypeScript reads identically: `cache_control: { type: "ephemeral" }`.

```typescript
cache_control: { type: "ephemeral" }, // top level: automatic

{ type: "text", text: "You are an expert on this large document...",
  cache_control: { type: "ephemeral" } } // on a block: manual
```